**Q: New to Claude Cowork. Where do I hook it up to the tools my team uses, and do I lose control over what it can reach?**

Open Customize → Connectors in Claude Cowork and set up your tools there. A connector links Cowork to one of your systems, such as Salesforce or Google Drive, so that Cowork can work with that system directly. Cowork is more powerful when it is connected this way. You don't give up control by connecting a tool, because you control the permissions and access.